`/powerup` is a Claude Code command that was added in version 2.1.90, released April 1, 2026. Running it offers interactive lessons that teach the features of Claude Code, and the lessons come with animated demos. It is entered as a slash command:

```
/powerup
```